Access to Claude Models on Google Cloud (Anthropic managed) comes in three cumulative levels, each assigned through Google Cloud IAM at the project level. The lowest level only reads workspace resources. The middle level keeps those read permissions and adds creating and changing workspace resources. The top level keeps all of that and adds permissions checked on the Anthropic organization. From lowest to highest, the predefined roles are `roles/claude.viewer` (Claude Viewer), `roles/claude.user` (Claude User) and `roles/claude.admin` (Claude Admin).